Brokers, shippers and 3PLs who want to vet a motor carrier before booking a load are the users that one Claude marketplace listing names for its product. That product is FlitIQ, which the listing calls an FMCSA carrier intelligence tool, and its plugin for Claude is listed as FlitIQ — FMCSA Carrier Intelligence.